Get RBAC Group, a beta organization endpoint of the Claude API for Claude Enterprise organizations only, has an example response describing an RBAC (role-based access control) Group whose `name` is `"Engineering"` and whose `source_type` is `"direct"`. Its `created_at` and `updated_at` fields are timestamp strings, both with the same value in the example:

```json
"created_at": "2024-10-30T23:58:27.427722Z",
"name": "Engineering",
"source_type": "direct",
"updated_at": "2024-10-30T23:58:27.427722Z"
```